**Where do pauses, tool results and the advisor reminder each fit in one Python loop?**

This loop uses the beta advisor tool with a `claude-haiku-5-5` executor and a `claude-opus-5-6` advisor. A `pause_turn` stop means a server tool is pending, so re-send. Any other stop except `tool_use` ends the loop. Tool results go first, then the reminder. `run_your_tools` is your dispatcher, returning one `tool_result` block per `tool_use` block. Skip the reminder if your system prompt says to call the advisor sparingly.

```python
client = anthropic.Anthropic()
NUDGE_TURN, MAX_TURNS = 2, 10
NUDGE_TEXT = (
    "You have not consulted the advisor yet. If the task has a non-obvious "
    "design decision or a failure mode you haven't ruled out, call advisor "
    "now before committing to an approach."
)
tools = [
    {"type": "advisor_20260301", "name": "advisor", "model": "claude-opus-5-6"},
    # ... your other tools
]
messages = [{"role": "user", "content": "Add retry logic to the upload script."}]
advisor_called = False

for turn in range(1, MAX_TURNS + 1):
    response = client.beta.messages.create(
        model="claude-haiku-5-5",
        max_tokens=4096,
        betas=["advisor-tool-2026-03-01"],
        tools=tools,
        messages=messages,
    )
    messages.append({"role": "assistant", "content": response.content})
    advisor_called = advisor_called or any(
        block.type == "server_tool_use" and block.name == "advisor"
        for block in response.content
    )
    if response.stop_reason == "pause_turn":
        continue
    if response.stop_reason != "tool_use":
        break
    results = run_your_tools(response.content)
    if results:
        messages.append({"role": "user", "content": results})
    if turn == NUDGE_TURN - 1 and not advisor_called:
        messages.append({"role": "user", "content": NUDGE_TEXT})
```